**How to pick scopes for importing and managing files in Zoom Docs**

These steps use `granular-scopes.md`, the reference file in the OAuth skill of the Zoom plugin (`partner-built/zoom-plugin`) in Anthropic's knowledge-work-plugins GitHub repository. The file maps each Zoom API endpoint to its granular OAuth scopes, draws on developers.zoom.us/docs/integrations/oauth-scopes-granular/, and spans products including Contact Center, Docs and Marketplace. Every Docs endpoint in it has two scopes listed: a plain form and the same string ending in `:admin`.

1. If the integration creates a file upload for a docs import or for attachments, note `docs:write:file_uploads` or `docs:write:file_uploads:admin`.
2. If it creates a new file by import, note `docs:write:import` or `docs:write:import:admin`.
3. If it checks the status of a file import, add the read counterpart, `docs:read:import` or `docs:read:import:admin`.
4. For a new file created without import, look under File Management, where the pair is `docs:write:file` and `docs:write:file:admin`.
5. Decide whether the integration handles metadata. Getting a file's metadata is mapped to `docs:read:file` and `docs:read:file:admin`, and modifying it is mapped to `docs:update:file` and `docs:update:file:admin`.
6. Add `docs:read:list_children` or `docs:read:list_children:admin` if it lists all children of a file, since that endpoint has a different scope from the metadata read.
7. Include `docs:delete:file` or `docs:delete:file:admin` if it deletes files.

An integration that uploads, imports and then checks import status would therefore note these plain forms:

```
docs:write:file_uploads
docs:write:import
docs:read:import
```